Only one omission is permitted among the three core headers of a direct HTTP call to Claude on the Claude API (`https://api.anthropic.com`). A request that carries a Developer API key in `x-api-key` may skip the bearer credential, as this header set does:

```
x-api-key: <Developer API key>
anthropic-version: 2026-10-21
content-type: application/json
```

The API version, such as `2026-10-21`, and the `application/json` content type have to be present either way. Without `x-api-key`, the third required header is `Authorization: Bearer <token>`.